**Where `create_agent` and `send_to_parent` come from**

Delegation in Claude Managed Agents (beta) requires no tool definitions from the developer. An orchestrator, the agent that hands out tasks, can be created with no tools at all and still call `create_agent`, `send_to_agent` and `list_agents`. Its workers can likewise call `send_to_parent` to report back, so a worker's system prompt can simply say to finish by calling it. The server supplies all four tools automatically, and the thing that triggers this is the `multiagent` block on the orchestrator's agent definition.